# Code review: a status line for a Python chat backend on the Claude API

**Change under review.** The author wants users to see progress while Claude Opus 5.6 reasons, and chose thinking titles, the short status lines that the Messages API streams while Claude thinks. The submitted code uses the Anthropic Python SDK:

```python
client = anthropic.Anthropic()

with client.beta.messages.stream(
    model="claude-opus-5-6",
    max_tokens=16000,
    thinking={"type": "adaptive", "display": "titles"},
    messages=[{"role": "user", "content": "Plan a cache migration in four steps."}],
) as stream:
    for event in stream:
        if event.type == "thinking":
            print(event.thinking, end="", flush=True)
```

**Comment 1 (blocking): the beta is missing.** Thinking titles are a beta feature offered on select models, and every request that asks for them has to carry `thinking-display-titles-2026-12-01`. As written, `"titles"` comes back as a 400 error. Add this argument to the call:

```python
    betas=["thinking-display-titles-2026-12-01"],
```

**Comment 2 (context): why the header exists.** A beta header is the way a caller opts in to an experimental feature or a new model capability ahead of its arrival in the standard API. Because the requirement applies per request, put the value in the shared code that builds calls instead of in one handler.

**Comment 3 (approved): two of three requirements are already met.** Titles on the Messages API need a streamed request, `thinking.display` set to `"titles"`, and the beta header. The first two are present here. Keep the streaming call if this is refactored, since a request that doesn't stream has `"titles"` treated as `"omitted"`.

**Comment 4 (minor): the answer never prints.** The loop handles only `thinking` events. Add a branch for `text` events that prints `event.text`, and skip thinking events whose string is empty.